A library's systems developer asks Claude to renew a list of loans in a desktop circulation program. He makes one API call, sees a request for a screenshot in the response, and his script exits with nothing renewed.

One call covers only one turn. The core of the computer use tool (`computer_toolset_20260801`) is the agent loop, a cycle in which Claude requests tool actions and the application runs them and returns the results to Claude.

Each round works the same way. A response with a `stop_reason` of `tool_use` contains one or more `tool_use` blocks. The script runs them in order on its container or virtual machine, then sends a `user` message with one `tool_result` for each block, matched by `tool_use_id` and echoing `"toolset_name": "computer"`. Claude either asks for more actions, starting another round without user input, or returns a text response when the task is complete.